**Suppose our proxy repairs a failed request to Claude Opus 5.5 and the retry succeeds. The user got an answer, so is there anything left to report?**

There is: report that you recovered. Claude Opus 5.5 has preserved thinking, so a change to the system prompt, tools or an earlier message can invalidate the thinking after it and fail the Claude API's prefix check. Your recovery got one request through, but the change is still sitting in the caller's own conversation history.

That is the reason a gateway, proxy or library should state plainly when it has recovered from a prefix-check failure for someone. Callers might not otherwise be able to see what was changed. In cases where you don't recover, pass the 400 error along unhidden.